A hobbyist programmer who uses Claude Max for weekend projects gave a research interview in April 2026 about his views. Later he wonders whether his opinions are studied in isolation or set beside the way he actually uses Claude.

His interview was an Anthropic Interviewer session, and Anthropic Interviewer is a research survey tool on Claude Free, Pro and Max. For sessions completed on or after March 23, 2026, Anthropic may combine a participant's interview responses with aggregated, privacy-preserving summaries of that participant's Claude usage data. The aim is to better understand how the perspectives people share relate to the ways people use Claude. Automated techniques carry out this analysis by grouping related responses together. His answers, then, may be linked with usage information, which takes the form of those aggregated, privacy-preserving summaries.